The `files-api-2025-04-14` beta header changes whether a Claude Files API response carries `expiresAt`, the file's expiry time. Requests that still send the header receive `expiresAt` only when an expiry was set. Through `$client->files` with no beta header, which needs Anthropic PHP SDK 0.43.0 or later, a file without an expiry comes back with `expiresAt` equal to `null`:

```php
use Anthropic\Core\FileParam;

$file = $client->files->upload(
    file: FileParam::fromString($content, 'name.txt', contentType: 'text/plain'),
);
// No expiresInSeconds was passed, so $file->expiresAt is null.
```